Grant applications pile up at a small nonprofit, and its developer has set up an agent to draft them. The Claude Managed Agents session exists, its ID is stored in `$SESSION_ID`, and now the developer, working in plain cURL, needs to hand over the first instruction.

In Managed Agents (beta), an instruction is sent as an event of type `user.message`. It goes inside an `events` array, and its `content` is a list of blocks, each with a `type` of `text` and the `text` itself. The request is a POST to the session's events endpoint:

```bash
curl -X POST https://api.anthropic.com/v1/sessions/$SESSION_ID/events \
  -H "Content-Type: application/json" \
  -H "x-api-key: $ANTHROPIC_API_KEY" \
  -H "anthropic-version: 2026-10-21" \
  -H "anthropic-beta: managed-agents-2026-04-01" \
  -d '{
    "events": [
      {
        "type": "user.message",
        "content": [{ "type": "text", "text": "Draft the budget narrative for the literacy grant" }]
      }
    ]
  }'
```

The agent's reply is read from the session's events, by streaming or polling.